**`auto`, a prompt instruction and `strict`: the recipe for Claude Fable 5.2 and Claude Opus 5.6**

`auto` is the `tool_choice` type to keep on models that reject forced calls, including Claude Fable 5.2 and Claude Opus 5.6. It lets Claude determine whether to call a tool, so the prompt has to state when the tool should be used. Adding `"strict": true` to the tool definition makes each completed call match `input_schema`. A reply without any call remains possible, so look for a `tool_use` block, as in this Python SDK line where `response` is the result of `client.messages.create`:

```python
calls = [block for block in response.content if block.type == "tool_use"]
```